**Does a `127.0.0.1` redirect have to match the homepage?**

It doesn't. A Linked billing app (Claude Platform OAuth, beta) can list redirect URIs on `127.0.0.1`, `[::1]`, or `localhost` without placing them on the homepage's domain; these are the local redirect URIs. The value they're excused from matching is worked out from the homepage URL, so `https://www.example.com` reduces to `example.com` once the leading `www.` is removed from the hostname. That result is called the app's domain.